Ask a search-equipped agent built on the Claude API about a famous real company, and a correct reply may say nothing about its searching, since the model could have known the fact already. Cases about real, named entities carry this risk whenever the intent is to test retrieval or tool use. Swapping in a little-known or made-up subject keeps parametric memory from supplying the result. An audit labels a case with this weakness "answerable from memory."